This `sandbox` block in a Claude Code `settings.json` combines several sandbox options for Bash commands:

```json
{
  "sandbox": {
    "enabled": true,
    "autoAllowBashIfSandboxed": true,
    "excludedCommands": ["docker compose *"],
    "filesystem": {
      "allowWrite": ["/tmp/build", "~/.kube"],
      "denyRead": ["~/.pgpass"]
    },
    "network": {
      "allowedDomains": ["github.com", "*.npmjs.org"]
    }
  }
}
```

`enabled` turns the sandbox on, and `autoAllowBashIfSandboxed` skips most permission prompts for sandboxed commands. `excludedCommands` runs `docker compose` outside the sandbox. Under `filesystem`, `allowWrite` opens two extra write paths while `denyRead` hides the PostgreSQL password file. `allowedDomains` pre-allows GitHub and npm.